**Q: Reviewing a webhook lockdown policy for Claude Platform on AWS. It denies `Create*`, `Update*` and `Delete*`. Anything missed?**

Secret rotation is missed. `RotateWebhookSecret` authorizes `POST /v1/webhooks/{id}/regenerate_signing_secret`, and its name begins with `Rotate`, so the `aws-external-anthropic:Create*`, `Update*` and `Delete*` wildcards don't match it. A principal that has been granted the action can still rotate a webhook's signing secret under that policy.

The full set of IAM actions to deny, if you want every write route under `/v1/webhooks` blocked, is:

```text
aws-external-anthropic:CreateWebhook
aws-external-anthropic:UpdateWebhook
aws-external-anthropic:DeleteWebhook
aws-external-anthropic:RotateWebhookSecret
```

The existing wildcards already catch the first three, so the fix is to add `RotateWebhookSecret` to the deny. The read actions `GetWebhook` and `ListWebhooks` are unaffected by these denies.